Stripe is a connector listed in the Claude marketplace, where it is described as "Payment processing and financial infrastructure tools." The listing includes an "Add to Claude" link for adding the connector to Claude. The tools come from the Stripe Model Context Protocol (MCP) server, which AI agents can use to interact with the Stripe API and search Stripe's knowledge base.